The iOS versioning and compatibility reference belongs to the Meeting SDK skill of the Zoom plugin, a partner-built Claude plugin in Anthropic's knowledge-work-plugins repository on GitHub. It records two observed baselines. The local iOS Meeting SDK package it looked at is version `v6.7.5.33005`. For documentation, it takes as its baseline the iOS Meeting SDK docs tree that was current when its crawl captured it.